The Salesforce connector supplies the CRM data for a renewal risk audit in Claude Cowork. It pulls the renewal book (the list of accounts coming up for renewal), each account's ARR (annual recurring revenue), the account owner, and any logged executive commitments. Because renewal date, ARR, and owner are taken from Salesforce as the authoritative record, the audit agrees with the forecast.